# How to revoke a leaked MCP tunnel token in Claude Enterprise

These steps are for an Owner or Primary Owner when one kind of MCP tunnel token, either setup or connect, has leaked. They apply to a tunnel whose page has a **Connect tokens** section and shows no **Beta** badge or **Beta token**. Begin immediately. The engineer who runs the tunnel stack handles the later steps that aren't yours.

1. **Open the tunnel's page.** In claude.ai, go to **Organization settings > Tunnels** (claude.ai/admin-settings/tunnels) and open the tunnel.
2. **Locate the token.** Look under **Setup tokens** or **Connect tokens**, depending on what leaked, and match the leaked value against the partial value shown as **Token**.
3. **Expect a disconnection.** Every cluster or host that uses a connect token drops off once that token is revoked, and stays disconnected until it receives a new one.
4. **Revoke.** Open the token's three-dot menu and select **Revoke**.
5. **Act on the result.** A revoke that fails twice moves you to the response for a compromised MCP tunnel. After a successful revoke, go straight on, without waiting for a connect token's open connections to end.

## The check that follows

Revoking is the first stage only. For as long as a setup token remains unrevoked, whoever holds it can add a certificate authority (CA) to the tunnel or revoke one. Revoking the token ends that ability but leaves any added CA active. The next stage is therefore a check of the tunnel's certificates and tokens, in which the engineer lists the CAs that should be present and you compare that list with **Certificates** on the tunnel's page.